**Q: Pyvar Portfolio Analytics advertises 50 functions, so I assume it installs 50 separate skills in Claude. Is that right?**

No. The Pyvar Portfolio Analytics plugin in the Claude marketplace includes a single skill, named `pyvar-portfolio-analytics`. That one skill runs all 50 of pyvar's portfolio-analytics functions, and it runs them on the live pyvar.com API. The number 50 counts functions, and the number of skills is one. According to the skill's description, those functions include Markowitz, Black-Litterman and risk-parity optimisation, Sharpe, Sortino and drawdown measures, Brinson attribution and Fama-French factor models.